**Three Fable IDs show up in our model picker, plus a few Mythos ones. Which should be the default for a brand-new service?**

Default to `claude-fable-5-2` (Claude Fable 5.2). It is the preferred ID for new work in the Fable and Mythos tier of the Claude API. The one exception is an organization that Anthropic has verified for Mythos access, which can pick `claude-mythos-5-2` instead.

The other entries in your picker aren't dead. Claude Fable 5.1 (`claude-fable-5-1`) is the previous Fable, and Claude Fable 5 (`claude-fable-5`) and Claude Mythos 5 (`claude-mythos-5`) are an earlier release. All three are still served and can be selected by ID, so existing services can stay on them. The Mythos IDs work only for verified organizations.